A cloud administrator has been asked to map where each Claude prompt and response ends up, who else holds a copy, and which settings are hers to manage. Under the zero data retention guarantee of Anthropic's Enterprise Frontier Safeguards (EFS), her company brings its own storage for inputs and outputs and stores its own data. Neither Anthropic nor the cloud provider keeps a copy once the data is delivered to storage the customer controls. Inputs and outputs are deleted promptly after they are written to the customer's own storage. Three tasks then belong to the customer: configuring its own access policies, configuring its own audit logging, and encrypting safety data with its own keys.